An organization that wants to know which terminals or environments its developers run Claude Code in can read that from the daily usage records. A value such as `"iTerm.app"` appears at the top level of a record, next to fields like `actor` and `date`. In the response of Get Claude Code Usage Report, the Claude API's beta endpoint `GET /v1/organizations/usage_report/claude_code`, that string is the `terminal_type` field.